**Q: New to this. My system prompt has long instructions for a dozen kinds of request, but any one conversation uses only a couple. Is there a way to load them on demand?**

Yes, with skills. You move parts of the system prompt behind a skill, and they load only when a task calls for them. Until then, those tokens stay out of the prompt you send to the Claude API.

The idea is called progressive disclosure: context is held back until the model needs it. Tool search does the same thing for tool definitions, keeping tools marked `defer_loading` out of the prompt until the model's search loads them. Deferring instructions can add an extra call or more tokens downstream, so let your eval show whether it makes your agent faster.